**Where a `ccpool_...` ID comes from and where it goes**

An ID beginning with `ccpool_` identifies a Claude Code self-hosted environment, a public beta feature for Team and Enterprise plans that runs cloud sessions on your own runner image. The admin page shows the ID in the environment's detail dialog, and the create-environment call returns it when you create the environment programmatically. To aim the example end-to-end test script at your test environment, put that ID in `CLAUDE_TEST_ENVIRONMENT_ID`. A CI job that still sets the legacy name, `CLAUDE_TEST_POOL_ID`, keeps working, since the script uses it when the current name has no value.